Conversation histories that an application assembles itself and sends to the Claude Messages API are worth checking for `assistant` messages that directly contain a `document` block. That arrangement produces a 400 error once requests use the newest API version. The change was introduced in Claude API version `2026-10-21`, which is selected through the `anthropic-version` request header.